**Q: I see `design_systems_migration_stop_requested` in our feed. So the migration halted at that instant and nothing else got published, right?**

A: Not quite. In the Compliance API, `design_systems_migration_stop_requested` means a member asked to stop a migration of Claude Design projects to claude.ai artifacts before it ended. From that point the migration doesn't start publishing any further projects, but it doesn't interrupt the ones it is already publishing, so those can still be published after the stop request. Two limits apply to the record itself: only an accepted request is recorded, and `GET /v1/compliance/activities` holds at most one such activity for each migration. Don't treat the event as a count of how many times someone tried to stop the run.